While Claude is working with tools in a loop, an application cannot treat the reasoning portion of each response as disposable. The Claude API requires that this content be kept and sent back during the tool loop. An agent that trims its history to save space must therefore hold on to these pieces, which are called thinking blocks, until the loop is over.